During a stretch of reasoning, a chat window can tell the user what Claude Opus 5.6 is currently working on if the model streams a short label for its activity. Those labels are called thinking titles, a beta feature on Claude 4 and later models. They're requested with `display: "titles"`. An application that chooses them gets titles in place of the thinking summary.